**An answer worth keeping even when the disk refuses it**

A subagent's output took API calls to produce, so trouble with the local results file should not throw it away. Anthropic's Python orchestration mode example for the Claude API reports a failed save and hands the result back regardless:

```python
except OSError as error:
    print(f"[journal] write failed: {error}", file=sys.stderr)
return result
```

On the reading side, a file that cannot be opened (`OSError`) or contains invalid JSON (`json.JSONDecodeError`) is treated as holding no entries, an empty dict. The write handling is in `journaled`, and the read handling is in `_load_journal`.